A discounted cash flow model is not delivered until its formulas recalculate with a status of "success". Reaching that point means running the `xlsx` skill's `recalc.py` script on the workbook after it is created or changed, fixing every error reported, and re-running the script. The arguments are the Excel file path and a timeout in seconds, as in this example with a 30-second timeout:

```bash
python recalc.py AAPL_DCF_Model_2025-10-12.xlsx 30
```

This mandatory procedure is given to Claude by the dcf-model skill in Anthropic's anthropics/financial-services repository.